The Claude Code prompt library, a set of copy-paste example prompts, draws its entries from various Anthropic guides. These include Common workflows, Best practices, and How Anthropic teams use Claude Code. Selecting the title of a prompt brings up an explanation labeled **Why this works**, which shows the pattern behind that prompt so that you can write prompts of your own.